**A renamed team drops out of an Inference hooks policy**

Picture a Claude Enterprise organization whose Inference hooks server, the service that allows or denies governed requests, has a rule for the group called Finance. If that group is later given another name, the rule stops applying to it. The opposite can happen as well: should a second group also be called Finance, its members fall under the same rule. Both outcomes follow from how group names in `actor.groups` work, since two groups may share one and any name may change.